**Decision Guide: When to Use `/debug` and What to Bring**

These questions apply to the debug skill in the Engineering plugin of Anthropic's knowledge-work-plugins repository.

**Do you have an error message or stack trace?** That is one of the skill's stated triggers, and it is also an input that the skill asks for.

**Does the problem depend on the environment or on a release?** The skill lists two trigger phrases for such cases: "this works in staging but not prod" and "something broke after the deploy".

**Is there no error, only wrong behavior?** The skill is also intended for times when behavior diverges from what is expected and the cause isn't obvious.

**What can you supply?** The skill asks for a description of the problem and says any of five inputs help: the error message or stack trace, steps to reproduce, what changed recently, logs or screenshots, and expected versus actual behavior. Because any of them helps, a session can begin without all five.

**Is a monitoring tool connected?** The skill marks this tool with the placeholder `~~monitoring`. When one is connected, Claude is directed to retrieve logs, error rates, and metrics from around the time of the issue, and to show recent deploys and config changes that may correlate with it.

**Is a source control tool connected?** Its placeholder is `~~source control`. With this connection, Claude looks for recent commits and PRs (pull requests) that touched the affected code paths and checks whether the issue correlates with a specific change.

**Is nothing connected?** The plugin's commands work standalone, so you can paste code, describe your system, or upload files.